`default_config.permission_policy` sets the permission policy for a toolset in Claude Managed Agents, and `configs[].permission_policy` overrides it for individual tools. A developer can, for example, allow everything but put `always_ask` on `bash`. When a call needs approval, an `agent.tool_use` or `agent.mcp_tool_use` event is followed by `session.status_idle` with `requires_action`, and the ids are in `stop_reason.event_ids`. The client sends one `user.tool_confirmation` per id:

```
result:"allow"|"deny"
```

An optional `deny_message` can be included. An `auto` call that comes back undetermined follows the same flow.